A 3D-printing service slices customer models with a Rust backend and wants failed-job reports rewritten in friendly language. Before wiring that in, the developer needs a minimal call proving that the backend can reach Claude through AWS.

The `anthropic` crate, added with `cargo add anthropic --features bedrock`, has a `bedrock_mantle` module for Claude in Amazon Bedrock's `bedrock-mantle` endpoint. Tokio is added alongside it with `cargo add tokio --features macros,rt-multi-thread`.

```rust
use anthropic::{
    platforms::bedrock_mantle,
    types::messages::{MessageCreateParams, MessageParam},
};

let client = bedrock_mantle::ClientBuilder::from_env()
    .region("us-east-1")
    .build()?;

let question = MessageParam::user("Hello, Claude");
let params = MessageCreateParams::new("anthropic.claude-opus-5-5", [question], 1024);
let message = client.messages().create(params).await?;
println!("{}", message.text());
```

`MessageCreateParams::new` takes the model ID, the messages and the token limit, in that order. `MessageParam::user` builds the user turn, and `message.text()` supplies the reply for printing. The account's eligibility for Claude Opus 5.5, which isn't marked Open, can be checked in the AWS console.